**What an organization puts in place so non-engineers can submit ideas**

For people outside engineering to turn their ideas into proto-specs, an organization supplies three things. Those people get access to Claude on claude.ai or Cowork, everyone agrees on one template for the document, and a shared location under version control receives the files while the product owner keeps watch over it. The list of prerequisites is empty. In Anthropic's AI-native SDLC playbook, this is the infrastructure for capturing intent as `intent.md`.